To change whether a Claude Console organization's members are able to send thumbs up / thumbs down feedback to Anthropic, an Admin first visits platform.claude.com/settings/privacy, which is the Data retention page. There the Admin looks for Usage data and feedback and then sets the control to on or off. The control being toggled in that last step is the feedback switch.